**Q: I'm building a support bot over a folder of help articles and want cited answers. How do I lay out the request?**

The Claude Cookbook's Citations notebook does this in Python for a made-up company, PetWorld. Each article becomes a document block with citations enabled. The documents fill one user message, and the question follows in the next:

```python
documents.append({
    "type": "document",
    "source": {"type": "text", "media_type": "text/plain", "data": body},
    "title": title,
    "citations": {"enabled": True},
})

response = client.messages.create(
    model="claude-sonnet-5-5",
    max_tokens=2048,
    system="You are a customer support bot working for PetWorld.",
    messages=[
        {"role": "user", "content": documents},
        {"role": "user", "content": [{"type": "text", "text": f"Here is the user's question: {QUESTION}"}]},
    ],
)
```

The `append` runs once per article, `client` is an `anthropic.Anthropic` instance, and the system prompt is shortened here from the notebook's version, which also asks for short, helpful answers.